# Worked Example: A Custom Connector That Needs Its Own OAuth Client

Priya is an Owner on a Claude Team plan. She wants to add a vendor's remote Model Context Protocol (MCP) server as a custom connector, and the vendor's documentation says that each customer must register an OAuth client.

**The URL.** In Organization settings > Connectors, she clicks "Add," hovers over "Custom," and selects "Web." The vendor documents the address as `https://example.com/mcp`, so she types it in full, keeping the `/mcp` path. She also confirms that it names no special port: the server must be reachable on HTTPS port 443, and Claude can't connect to an address like `https://example.com:8443/mcp`. Claude then fills in a name, which she checks because members will see it in the connectors list.

**The sign-in method.** Claude detects a method, and she could change it to "OAuth," "API key," or "No sign-in." This server uses "OAuth," which offers three ways for Claude to identify itself: "Claude's OAuth client (CIMD)," "Automatic registration (DCR)," and "Your own OAuth client."

**Her own client.** The third choice is right only when the server's documentation requires a client that you register yourself, as it does here. Priya enters the client ID. The server also issued a client secret, so she enters that too. For the client's redirect URL she registers:

```
https://claude.ai/api/mcp/auth_callback
```

**Tools without an account.** Some of the vendor's tools need no account. So that those work immediately, she turns on "Sign in when needed," found in the three-dot menu under Other options.